**Q: We're cutting scope for next quarter and every stakeholder says their item is essential. Does the roadmap-update skill have a way to bucket requests?**

It offers MoSCoW. The roadmap-update skill in Anthropic's Product Management plugin suggests this framework for scoping a release or quarter, negotiating with stakeholders about what fits, and forcing prioritization conversations. Items go into four categories:

- **Must have** items are non-negotiable commitments, and the roadmap is a failure without them.
- **Should have** items are important and expected, but delivery is viable without them.
- **Could have** items are desirable but clearly lower priority, and are included only if capacity allows.
- **Won't have** items are explicitly out of scope for the period, and the skill says listing them is important for clarity.